A compliance counsel at a regional bank comes back from two weeks of leave. Before she left, several new rules had been compared against the bank's policies and some mismatches were flagged, and she now wants to know which of them are still unresolved.

The tool for this is the `gaps` skill, part of the Regulatory Counsel plugin (regulatory-legal) in Anthropic's claude-for-legal GitHub repository. That plugin watches regulatory feeds, diffs new regulations against a policy library, and surfaces gaps. The `gaps` skill is its open gaps tracker: it shows what has been flagged and not yet closed. She invokes it as:

```
/gaps
```

As with every output of the plugin, the result is a draft for attorney review and not a legal conclusion, so she reviews it, verifies it and decides what to do.